Turning an ordinary written description into a working phone agent is a job Claude can do through a connector from the Claude marketplace. The user explains the agent in plain language, and Claude creates it, chooses its voice and languages, attaches a knowledge base and deploys it. These steps come from the connector for ThunderPhone, the voice AI platform for agents that answer and place real calls.